**Q: How does the Anthropic SDK know who I am when I run Google Cloud Claude code on my workstation? I never passed it a token.**

It relies on Application Default Credentials. When you use the Anthropic SDK with Claude Models on Google Cloud (Google managed), the client (for example `AnthropicVertex` in Python or TypeScript) authenticates with those Google Cloud credentials.

For local development, have the gcloud CLI installed. If Application Default Credentials aren't set up on the machine yet, you might need to run:

```bash
gcloud auth application-default login
```

The identity behind those credentials must hold an IAM role that includes `aiplatform.endpoints.predict`, such as `roles/aiplatform.user`. Note that cURL follows a different route: its token comes from `gcloud auth print-access-token`, which uses the gcloud CLI's own login.